On a busy Friday, a retailer's counsel rushed through the questions about a supplier dispute and left the strategy ones blank. Now he wants the letter. In the litigation-legal plugin of Anthropic's claude-for-legal repository, those questions form the intake's strategic block, covering leverage, BATNA, tone and privilege filters. When an intake shows `strategic_block: skipped` or `partial`, the `demand-draft` skill has Claude prompt him before the pre-draft gate, its checklist ahead of drafting. He gets two choices. He can pause and complete the block:

```
/demand-intake [slug] --resume-strategic
```

Or he can proceed anyway. The prompt warns that this produces a usable letter whose strategic sections will be generic. Every section of the draft that depends on a skipped question then carries an inline flag in the form `[SME VERIFY: [specific question]]`.